**Q: I've got a page object from pdfjs-dist. How do I draw it onto an HTML canvas?**

Ask the page for a viewport at the scale you want, size the canvas to match it, and pass the canvas's `'2d'` context and the viewport to `page.render`. In the PDF skill reference from Anthropic's anthropics/skills repository, where `pdf` is a loaded document, the steps are:

```javascript
const page = await pdf.getPage(1);
const viewport = page.getViewport({ scale: 1.5 });

const canvas = document.createElement('canvas');
const context = canvas.getContext('2d');
canvas.height = viewport.height;
canvas.width = viewport.width;

await page.render({ canvasContext: context, viewport: viewport }).promise;
document.body.appendChild(canvas);
```

The canvas takes its height and width from `viewport.height` and `viewport.width`. Await the `.promise` of what `render` returns. The example then appends the canvas to the document body.